**From the transcript** is the part of an expanded risk detection finding in Claude Managed Agents that shows the evidence. When an administrator wants more than that evidence and needs the whole session, the path is to open one of the excerpts and click **Open session**. The label becomes visible after the finding is expanded.